**Standing mode in the crm-autopilot skill**

Anthropic's small-business plugin, published in the GitHub repository anthropics/knowledge-work-plugins, includes a skill called crm-autopilot. A CRM (customer relationship management system) is the record a business keeps of its contacts and deals. Standing mode is the skill's scheduled sweep. Without it, the skill is a tool that the owner has to remember to use. With it, the skill keeps the CRM current on its own.

Each run follows seven steps:

1. Pull everything since the last run: sent and received mail with external contacts, completed calendar events and new call transcripts.
2. Resolve each item to a contact and a deal.
3. Log the activity.
4. Extract structured fields and propose updates.
5. Find deals that have gone quiet and draft the next touch.
6. Refresh the next-step queue.
7. Report what needs the owner.

The first step depends on knowing when the previous run happened, so the skill instructs Claude to record the timestamp of every run. The next sweep starts from that point. The skill's reason is that logging the same meeting twice is a visible error, and it clutters the record the owner relies on.

Standing mode also has limits. It must never, on its own, change a deal stage, close a deal or mark it lost, create a deal, send a follow-up, or delete anything. Stage is protected because it drives forecasts that the owner reports to other people. All five actions are proposed and then wait for the owner. The stated point of a standing run is that the owner can ignore it for a week without anything irreversible happening.